One helper function should handle both the first token and later renewals, decides the developer of a sports-club newsletter generator. What does each call need?

Claude Platform OAuth, currently a Beta Service, serves both at `https://auth.claude.com/v1/oauth/token`. The shared part of each `POST` body is client authentication, where `client_assertion` is a JWT issued by the app's identity provider:

```
client_id=<client ID>
client_assertion_type=urn:ietf:params:oauth:client-assertion-type:jwt-bearer
client_assertion=<JWT>
```

The first call exchanges the code from the callback. It repeats the `redirect_uri` of the authorization request and includes the PKCE verifier:

```
grant_type=authorization_code
code=<code>
redirect_uri=<same URI as before>
code_verifier=<PKCE code verifier>
```

A renewal adds only two parameters:

```
grant_type=refresh_token
refresh_token=<refresh token>
```

The body can be JSON or form-encoded, with `Content-Type` set to match. A confidential client may send `client_secret` in place of the two assertion parameters.